**Converting SDK federation calls to curl**

*My teammate's Python uses `federation.issuers` and `federation.rules`. I'm rewriting it as plain HTTP and guessed the URL has a `federation` folder with `issuers` beneath it. Right?*

No, the nesting exists in the accessor but not in the URL. Anthropic's Python SDK groups the two workload identity federation resources of the Admin API under `client.beta.organization.federation`, while the REST paths are flat and use underscores:

| Python accessor | REST path |
| --- | --- |
| `client.beta.organization.federation.issuers` | `/v1/organizations/federation_issuers` |
| `client.beta.organization.federation.rules` | `/v1/organizations/federation_rules` |

Each resource supports `create`, `list` and `archive`. Both are OAuth-only, so your curl requests need an `org:admin` token in an `authorization: Bearer` header; an API key is rejected. Curl also needs an `anthropic-version` header, for example `2026-10-21`, on every request.